**Making sure a scheduled Cowork task can open a web page**

For a scheduled task in Cowork to retrieve a particular page, the simplest step is to write its URL into the task's instructions; an address turned up by a search or by a previous fetch also qualifies. This requirement holds when the task runs in neither Auto mode nor Skip all approvals mode, and it does not cover third-party deployments. Claude Desktop placed it on web fetch with v4.29.0, released 2026-10-27.